The research agent in Anthropic's DeepResearch Bench II evaluation of Claude Sonnet 5.5, Claude Opus 5.5, Claude Fable 5.1, and pre-release Claude Fable 5.2 worked with search and fetch tools hosted by the evaluation harness, and it had no shell. The tools drew on an Anthropic web index holding nothing dated after March 17, 2026. Each task's source article was filtered out, along with the benchmark's own paper and dataset. The agent ran 12 to 33 searches per task, counting refused attempts, and roughly a quarter of its fetches returned an error.